Should a Java client stop reading when an error shows up on a Claude Managed Agents stream? No. The session may still have work in progress, so the client logs the error and stays connected. Leaving the loop is reserved for a terminated session or an idle event whose stop reason is not `requires_action`. In the Anthropic Java SDK's beta API, the check that recognizes the error event is `event.isSessionError()`.

```java
for (var event : stream) { // Java SDK 3.3.0+
    if (event.isSessionError()) {
        System.out.println("\n[Error]");
    } else if (event.isSessionStatusTerminated()) {
        break;
    }
}
```